Following a troubleshooting tip, the only developer at an indie board-game app goes looking for a way to create a certain kind of access key and cannot find one. The company has a single Claude Console organization with nothing above it.

That makes it a standalone Claude Console organization, meaning one with no parent organization. A standalone organization cannot create a Compliance Access Key, so Compliance API fixes that require such a key do not apply to it.

The Activity Feed, `GET /v1/compliance/activities`, is still within reach. The organization can query it with a Console Admin API key (`sk-ant-admin01-...`) that was created while the Compliance API was enabled. Timing matters: an Admin API key created while the Compliance API was not enabled lacks the `read:compliance_activities` scope and gets a 403 `permission_error`. In that case the developer creates a new Admin API key with the Compliance API enabled.